# One Script, Several Scans or a Sequence: Three Script-Running Plugin Commands Compared

The command-development skill of the plugin-dev plugin, in Anthropic's claude-plugins-official repository, includes three example Claude Code slash commands that center on running scripts shipped with a plugin. Each runs its scripts through inline bash (an exclamation mark followed by a command in backticks) and reads its first argument as `$1`.

| | Simple Plugin Command | Script-Based Analysis | Multi-Script Workflow |
|---|---|---|---|
| File | `commands/analyze.md` | `commands/full-audit.md` | `commands/release.md` |
| `argument-hint` | `[file-path]` | `[directory]` | `[version]` |
| `allowed-tools` | `Bash(node:*), Read` | `Bash(*)` | `Bash(*), Read` |
| `model` | not set | `sonnet` | not set |
| Scripts run | one | three | four |

The simple command pairs a file reference, `@$1`, with one Node script:

```markdown
!`node ${CLAUDE_PLUGIN_ROOT}/scripts/quality-check.js $1`
```

The audit command gives every script a labelled section of its own, covering a security scan, a performance analysis and a best practices check. One section reads:

```markdown
**Security scan:**
!`bash ${CLAUDE_PLUGIN_ROOT}/scripts/security-scan.sh $1`
```

After the three sections, the prompt asks Claude to analyze all results and produce one comprehensive report.

The release command organizes its scripts by order. Its numbered steps are pre-release validation, build artifacts, run test suite and package release, executed sequentially for the version given as `$1`:

```markdown
**Step 1 - Pre-release validation:**
!`bash ${CLAUDE_PLUGIN_ROOT}/scripts/pre-release-check.sh $1`
```

Claude is then asked to review every step's output and report any failures or warnings, the location of the build artifacts, a test results summary, next steps for deployment and a rollback plan if one is needed.